# Rollout questions about Claude for Intune

Claude for Intune is a managed version of Claude for iOS for Enterprise plan organizations that use Microsoft Intune. It needs iOS or iPadOS 18.0 or later and signs in with Microsoft only.

**Which app should employees install?**
Wherever your organization requires Intune protection, employees on managed or employee-owned iPhones and iPads should install Claude for Intune and not the standard Claude app. The two are separate App Store apps, and your Intune app-protection policies apply to Claude for Intune.

**Is the app managed as soon as it's installed?**
No. It becomes "managed" only once the user signs in with organization credentials after installing it, and that may take a restart.

**When can I announce it?**
Give the new app-protection policy about 30 minutes to reach employees. Then have a single employee sign in first, and tell the rest afterward.

**How do I confirm that the test worked?**
In the Microsoft Intune admin center, go to "Apps," then "Monitor," then "App protection status." You should see Claude for Intune listed for the test employee with your policy applied.

**Will I always have to type the bundle ID into the policy?**
No. Entering `com.anthropic.claudeforintune` through "Select custom apps" is the method for as long as Claude for Intune is absent from Microsoft's protected apps list. Once Microsoft adds it, admins will choose it from the list of public apps instead.